# How to read MCP logs in Claude for Desktop on macOS and Linux

Claude for Desktop records its Model Context Protocol (MCP) activity in log files. An MCP server is a program that supplies capabilities such as tools to the app, and these files show how the connection to each server is going.

**Step 1: Find the directory.** On macOS the files are in `~/Library/Logs/Claude`. On Linux they are in `~/.config/Claude/logs/`.

**Step 2: Pick the file that matches your question.**

| File | What it holds |
|---|---|
| `mcp.log` | General logging about MCP connections and connection failures |
| `mcp-server-SERVERNAME.log` | The stderr (standard error) output of the named server |

For a server configured under the name `weather`, the second pattern gives `mcp-server-weather.log`.

**Step 3: Watch the files while you use the app.** The following command lists recent entries and keeps printing new ones as they arrive. Its wildcard matches both kinds of file.

On macOS:

```bash
tail -n 20 -f ~/Library/Logs/Claude/mcp*.log
```

On Linux:

```bash
tail -n 20 -f ~/.config/Claude/logs/mcp*.log
```

**Step 4: Read the per-server file with care.** A line in `mcp-server-SERVERNAME.log` is not necessarily a fault. A stdio server exchanges JSON-RPC messages over standard output and must never write anything else there, so it may send all of its logging to stderr. In a Python stdio server, for instance, the standard `logging` module writes to stderr:

```python
import logging

logger = logging.getLogger(__name__)
logger.info("Processing request")  # writes to stderr
```

Informational output of this kind shares the file with real errors, so judge each line by its content.